A portfolio manager once lowered the growth rate in a valuation spreadsheet and watched the share price stay put, because someone had pasted computed numbers into the projections. She wants to be sure a model built with Claude will respond to her changes.

The dcf-model skill in Anthropic's financial-services repository makes "Formulas Over Hardcodes" non-negotiable. Every projection, margin, discount factor, present value and sensitivity cell must be a live Excel formula, never a number calculated in Python and written in. With openpyxl, the skill contrasts the two approaches:

```python
ws["D20"] = "=D19*(1+$B$8)"      # correct
ws["D20"] = calculated_revenue   # WRONG
```

The skill tells Claude to stop if it catches itself computing something in Python and writing the result. Its reason is that the model must flex when the user changes an assumption.